For an internal status board, a site reliability engineer wants to show when each OAuth login used by her agents runs out. Some entries come back with no date at all, and she wonders whether to decode the token to find one.

There is no token to decode. In the Claude API's Managed Agents beta, creating an `mcp_oauth` vault credential (an OAuth login for an MCP server) with POST `/v1/vaults/{vault_id}/credentials` returns an `auth` object that never includes the access token. It holds `type`, `mcp_server_url`, an optional `expires_at` and an optional `refresh` object for token refresh settings.

The `expires_at` field gives the access token's expiry in RFC 3339 and is absent if the expiry isn't known, so her board should show "unknown" for those entries. The create request accepts an optional `expires_at`, which must be in the future.